Before SEP-2149 established a charter process for the Model Context Protocol (MCP), the group working on agent skills over MCP relied on a repository README as its charter in practice. The README belonged to modelcontextprotocol/experimental-ext-skills. On April 14, 2026, it was formalized into the initial charter of the Skills Over MCP group.